Tax season makes a filing-prep assistant's threads very long. Its developer returns thinking blocks to a Claude model with preserved thinking and needs a safe place to divide old messages, which get summarized, from recent ones, which get resent verbatim. This is keep-tail compaction (beta `compact-2026-09-04`, Messages API, select models). Kept thinking is subject to conditions, one of which restricts the cut position. Ending the older part on an assistant reply and starting the tail with the next `user` message satisfies it. In Python, for a `history` list where each turn is one `user` message plus one reply:

```python
KEEP_TURNS = 2
split = -2 * KEEP_TURNS
older, recent = history[:split], history[split:]
```

`older` goes into the compaction request, and `recent` follows the returned block unchanged. This settles only the cut position. The remaining conditions for kept thinking must also hold for the tail's thinking to stay valid.